**When an Entra API can't move to v2.0 tokens for a Claude connector**

Registering an MCP server URL from an unverified domain normally means switching the Microsoft Entra API registration to v2.0 access tokens, which a service validating those tokens may not accept. A Claude connector developer can avoid that switch. If the MCP server itself handles v2.0 tokens, it can get its own registration with an exposed scope and its URL, and clients then request that scope; this is the separate app registration option. Alternatively, hosting the server on a tenant-verified domain and registering that URL is the custom domain option.